The remote session family of the Compliance API, open only to Claude Enterprise organizations, includes sessions that run in the cloud, such as Cowork in the cloud. No default retention period applies to its transcripts. That does not make them permanent: a cloud session that Claude launched from a chat is tied to the chat and is deleted along with it. The same happens when the organization's custom conversation retention period is what deletes the chat.